The ServiceNow connector for Claude can be provisioned for an organization by that organization's ServiceNow admin. When it has been set up this way, the tools available to a user reflect the admin's configuration. The statement is conditional: it applies to organizations where a ServiceNow admin did the provisioning of the connector.